Volunteers at an animal shelter ask an assistant for donation totals, and Claude computes them with a script. The developer wants to store whatever the script printed next to the written answer, but hasn't found where it arrives.

The assistant relies on programmatic tool calling, the Claude API feature in which code in a code execution container (tool version `code_execution_20260120` or later) calls application tools. Once all of those calls are answered and the code completes, the response includes a `code_execution_tool_result` block:

```json
{
  "type": "code_execution_tool_result",
  "tool_use_id": "srvtoolu_xyz789",
  "content": {
    "type": "code_execution_result",
    "stdout": "Analysis complete. Top 5 customers identified from 847 total records.",
    "stderr": "",
    "return_code": 0,
    "content": []
  }
}
```

Printed output is in `stdout` of the inner `code_execution_result`, alongside `stderr`, `return_code` and a `content` array. He should save `stderr` too, since a timed-out tool call is reported there.